**Been hunting for the snapshot date to tack onto Claude Sonnet 5.5 for Google Cloud, like `@2025...` on the older models. Where's it published?**

There's no date to add. On Claude Models on Google Cloud (Google managed), Claude Sonnet 5.5 is simply `claude-sonnet-5-5`. The other 5-series Opus, Sonnet and Haiku IDs are undated too:

- Claude Opus 5.6, 5.5 and 5 are `claude-opus-5-6`, `claude-opus-5-5` and `claude-opus-5`.
- Claude Sonnet 5.6, 5.5 and 5 are `claude-sonnet-5-6`, `claude-sonnet-5-5` and `claude-sonnet-5`.
- Claude Haiku 5.5 is `claude-haiku-5-5`.

If you also try Claude Opus 5.6, your project needs data sharing turned on or zero data retention approved for that model. Otherwise, requests return a 403 error.